Anthropic's collaboration with the Garvan Institute of Medical Research was announced in March 2026. Under it, Anthropic provided what it called a significant investment in Claude credits, directed at supporting the Australian institute's genomics research. Anthropic recounts the announcement in its customer Q&A "How the Garvan Institute is changing the way it does science with Claude."